**Programmatic tool calling when the work overruns**

Programmatic tool calling, in which Claude's code calls your tools on the Claude Messages API, allows about 4 minutes per result and doesn't accept async calls. For longer work, send a final result inside that window that says the work continues:

```json
{ "type": "tool_result", "tool_use_id": "toolu_07", "content": "Job 31 is still in progress." }
```

Claude then obtains the output through a later tool call. If a different async call has finished, its late result (the follow-up `tool_result` carrying the outcome) may go in this same message.